Superhuman Mail, according to its Claude marketplace listing, "helps you stay on top of email" through three features. Auto Labels sorts messages that need a reply apart from those that are FYI. Auto Drafts writes replies in the user's own voice. Auto Archive takes low-priority emails out of the inbox and does not delete them.